**Q: Do all three `url_sources` keys on web fetch take the same values?**

No. `url_sources` controls which parts of a conversation can supply URLs to the Claude API's web fetch tool. Its `user_input` key, for user messages, takes only `"all"` or `"none"` as its `type`. The keys `client_tool_results` and `server_tool_results` take those two plus `"only"` or `"except"` filters that name tools. A `server_tool_results` filter names `web_search` or `web_fetch`.

Here, search results supply URLs but previously fetched pages don't:

```json
{
  "tools": [
    { "type": "web_search_20250305", "name": "web_search" },
    {
      "type": "web_fetch_20260318",
      "name": "web_fetch",
      "url_sources": {
        "server_tool_results": {
          "type": "only",
          "tools": [{ "type": "tool_reference", "name": "web_search" }]
        }
      }
    }
  ]
}
```

The parameter also works with `web_fetch_20250910`, `web_fetch_20260209` and `web_fetch_20260309`.